After every tournament, an esports league's site imports a match analysis written by Claude. The importer looks for particular headings, and the developer has been patching it each time a report arrives with a new arrangement.

Strict output requirements, such as API responses or data formats, call for the strict form of the template pattern in an Agent Skill, the instructions that Claude reads from `SKILL.md`. The template opens with a firm order and fixes every part:

````markdown
ALWAYS use this exact template structure:

```markdown
# [Analysis Title]

## Executive summary
[One-paragraph overview of key findings]

## Key findings
- Finding 1 with supporting data
- Finding 2 with supporting data
- Finding 3 with supporting data

## Recommendations
1. Specific actionable recommendation
2. Specific actionable recommendation
```
````

The summary is limited to one paragraph, each finding carries supporting data, and the recommendations are numbered, specific and actionable. Where adaptation is useful, a looser template fits better.